**Q: If I run `/brand-review` from Anthropic's marketing plugin, what does the response look like?**

A: The brand-review skill, in the marketing plugin of Anthropic's knowledge-work-plugins repository, tells Claude to present its review in four parts. Summary comes first, with an overall assessment, strengths and improvements. Detailed Findings follows, with each issue listed in a table. Revised Sections is third and shows before/after rewrites for the most severe issues. Legal/Compliance Flags comes last and lists legal or compliance concerns separately. The skill is triggered by the command below, or by asking Claude to review, check, or audit content against brand guidelines.

```
/brand-review
```